**Q: Before I promise my team anything: what are the catches when building on Zoom AI Companion?**

A: The AI Companion Integration guide in the partner-built Zoom plugin for Claude (anthropics/knowledge-work-plugins) lists several limitations for Zoom AI Companion, Zoom's AI features for summaries, transcripts and more. First, most AI Companion panel features are not available via API. Second, some endpoints require an admin role. Third, summaries and transcripts are not instant after a meeting, since they need processing time. Fourth, real-time access through RTMS, the SDK for streaming live transcripts, requires Zoom's approval. The same list adds that the Zoom Meeting SDK does not support bots and says to use RTMS instead.